**Our Claude SDK has been pinned for a while, and Claude Tag API calls are failing. Dig into the errors first, or upgrade?**

Upgrade first. When you call the Claude Tag API with an SDK or the `ant` CLI, installing the latest version is the first troubleshooting step.

If requests still fail, read the error, which follows the standard Claude API error shape. Where one HTTP status has several causes, the response can include `error.details.error_code`. Look that value up in the Claude Tag API's list of error codes. When the response has no code, go by the HTTP status. The API is in beta for Claude Enterprise organizations and needs the header `anthropic-beta: experimental-claude-tag-2026-10-21`.